A web producer reviews an AI-edited page. Every word is correct, but the new card landed in the outer section instead of the small box meant to hold it. She wonders which quality in a model addresses that.

Gradial, the marketing execution platform in Anthropic's case study on Claude Opus 4.7, calls it structural awareness: handling placement within complex design systems. In Gradial's evaluations, the leading models all achieved near-perfect content accuracy, and Claude differentiated itself on placement. CEO Doug Tallmadge said: "On tasks requiring precise component nesting, like placing a content card inside a specific sub-container rather than a generic parent element, Opus often demonstrates better understanding of existing page structure." He added that where design systems and customer journeys are complex, "that structural intelligence is critical."